**Showing old and new amounts side by side**

For a quarterly cost review, Henrik, a budget analyst, wants lines such as "raised from $1,000 to $1,500". He has been storing yesterday's value in a spreadsheet to compute them.

The `platform_spend_limit_updated` activity in Anthropic's Compliance API feed (`GET /v1/compliance/activities`) already holds both figures for an org-level spend limit. `previous_limit_usd` is the threshold before the change and `limit_usd` the threshold after it, both in USD cents. `limit_action` is the action taken when the limit is reached: `notify_only` or `notify_and_pause`.

```json
{
  "type": "platform_spend_limit_updated",
  "previous_limit_usd": 100000,
  "limit_usd": 150000,
  "limit_action": "notify_and_pause"
}
```

This excerpt reads as $1,000 raised to $1,500. All three fields are set only when the amount changed. The same activity type is also logged when a limit is snoozed or its snooze is removed, and Henrik skips those entries because they lack the amounts.